**Models supported by Resumable Messages**

Resumable Messages, the beta Claude API feature that finishes a paused response in a later request with a resumption token, supports 14 models:

- Fable: `claude-fable-5-2`, `claude-fable-5-1`, `claude-fable-5`
- Mythos: `claude-mythos-5-2`, `claude-mythos-5-1`, `claude-mythos-5`
- Opus: `claude-opus-5-6`, `claude-opus-5-5`, `claude-opus-5`, `claude-opus-4-8`
- Sonnet: `claude-sonnet-5-6`, `claude-sonnet-5-5`, `claude-sonnet-5`
- Haiku: `claude-haiku-5-5`

The feature uses the beta header value `resumption-2026-10-08`.